Claude for Excel can be connected through a third-party platform. If an organization routes its AI traffic through Amazon Bedrock, Google Cloud Vertex AI, Microsoft Foundry, or an LLM gateway, the organization's admin can deploy the Excel add-in without individual Claude accounts. This differs from a personal installation from Microsoft AppSource, in which the user signs in with a Claude account.